**Q: Should a person still check AI-written retail marketing before it goes live?**

A: Yes, Anthropic's Enterprise AI Transformation Guide for Retail recommends human review of AI-generated marketing content before publication. The advice sits under advertising and marketing standards, where the guide summarizes FTC requirements in three points: AI-generated marketing claims must be accurate, endorsements must be disclosed, and sponsored content must be transparent.

Alongside human review, the guide gives a second recommendation. Retailers should develop clear brand guidelines for AI in order to prevent inaccurate product claims or synthetic reviews.